Shoppers using a used-car search chat stare at a blank bubble while Claude Sonnet 5.5 checks listing after listing. The app uses adaptive thinking, and its front end draws only `text` blocks.

The model is writing notes, but those longer than a sentence or two arrive as progress-update `thinking` blocks, which are empty at the default `thinking.display`. Two changes make them visible.

On the request, set `display` inside `thinking` to `"updates"` and send this beta header:

```text
anthropic-beta: thinking-display-updates-2026-08-18
```

The field is spelled `display_` in Ruby and `Display` in C# and Go.

In the front end, keep rendering `text` blocks and also render every `thinking` block that has text, which is a summary of the note. This setting is for adaptive thinking only: with thinking type `between_tools`, the summaries are already present, and sending `display` returns a 400 error.